# Worked Example: The Life Cycle of a Claude Tag Bundle Domain in Python

This example runs through every method of the beta resource `client.beta.organization.claude_tag.bundles.domains` in the Anthropic Python SDK: `create`, `list`, `retrieve`, `update` and `delete`. The variable `client` is an SDK client, `bundle_id` identifies the Claude Tag bundle, `domain_id` identifies one of its domains, and `create_params` and `update_params` are dictionaries of request parameters.

```python
domains = client.beta.organization.claude_tag.bundles.domains

created = domains.create(bundle_id, **create_params)
page = domains.list(bundle_id)

current = domains.retrieve(domain_id, bundle_id=bundle_id)
changed = domains.update(domain_id, bundle_id=bundle_id, **update_params)
removed = domains.delete(domain_id, bundle_id=bundle_id)
```

The first two calls address the collection, `/v1/organizations/claude_tag/bundles/{bundle_id}/domains`. `create` posts to it, and `created` is a `BetaClaudeTagBundleDomain`. `list` sends GET to it, and `page` is a `SyncPageCursor[BetaClaudeTagBundleDomain]`, a result paginated by cursor. A bundle's `credentials` and `targets` list in the same manner, returning `SyncPageCursor[BetaClaudeTagBundleCredential]` and `SyncPageCursor[BetaClaudeTagBundleTarget]`.

The last three calls address one domain, at `/v1/organizations/claude_tag/bundles/{bundle_id}/domains/{domain_id}`. Reading uses GET and editing uses POST, and `current` and `changed` are both `BetaClaudeTagBundleDomain` objects. Removal uses DELETE, and `removed` has a different type, `BetaClaudeTagDeletedBundleDomain`.

The position of `bundle_id` shifts between the two groups. It leads the argument list in `create` and `list`. In `retrieve`, `update` and `delete`, the domain's ID takes first place and `bundle_id` has to be written as a keyword, since the signatures declare it keyword-only. Methods for a single credential or a single target follow that convention too.